A student club treasurer is writing a small dashboard that shows each member their own Zoom meetings, profile, recordings and webinars, and later maybe a chat bot. He needs the names of the usual permissions.

The Zoom plugin's OAuth skill, in Anthropic's knowledge-work-plugins repository, lists common Classic scopes, the broad permission strings of Zoom OAuth. For viewing one's own data there are `meeting:read`, `user:read`, `recording:read` and `webinar:read`, covering meetings, profile, recordings and webinars. `meeting:write` creates and edits one's own meetings. The account-wide versions are `meeting:write:admin`, `user:write:admin`, `recording:write:admin` and `webinar:write:admin`, which manage the account's meetings, users, recordings and webinars. Team Chat bot access uses `imchat:bot`.

His dashboard only displays each member's own information, so the four `:read` scopes fit it, and `imchat:bot` is the one for the bot.